An instructional coach is assembling a list of supports that teachers can safely use with students below grade level in history and civics. Rule R4 in the social studies reference of Anthropic's `k12-lesson-differentiation` skill accepts several. Sentence supports for analysis take the form "This source shows ___ because ___. This matters because ___." Tiered texts keep the same topic, essential question and questions across tiers while changing reading complexity. Visual primary sources, such as photographs, maps and political cartoons, serve as concrete entry points before text-based sources. Graphic organizers are matched to the thinking type. A reduced source set works with an explicit transfer step: "Analyze this one source first, then apply the same thinking to the second source." Each is meant to support thinking without revealing answers.